Chat and voice mode messages on Claude Enterprise can begin failing when the organization's key management service goes down, though not necessarily right away. Such messages are among the requests that store data under the organization's key, and these have a window of as much as 1 hour in which they might go through. Past that window, failures continue until the key is reachable. This is how Claude behaves whenever Anthropic can't reach a customer-managed encryption key (CMEK), whatever the cause.